Placing `model` in the URL, or `anthropic_version` and `anthropic_beta` in the request body, does not count as rewriting a request when a Claude SDK platform client does it for its platform. The rules shared by the Claude SDKs treat such moves as mapping. Their name for this work is protocol translation, and the distinction is written down in the CLAUDE.md contributor file of the anthropic-sdk-typescript repository.